# How to Start a Dashboard with the LSEG Plugin's `/macro-rates` Command

This guide covers the inputs to `/macro-rates`, the macro and rates dashboard command in the partner-built LSEG Financial Analytics Plugin (GitHub repository anthropics/financial-services), and the first data it fetches.

**Know the argument pattern.** The command's argument hint reads:

```
<country e.g. US> [timeframe e.g. 5Y]
```

**Supply a country.** This is the only required input. The command's examples are US, DE, GB, JP and CH.

**Choose a timeframe if you want one.** The timeframe sets the span of the historical series. Leave it out and the default of 3Y applies.

**Name particular indicators if you have any.** Specific indicators of interest are a third input, and they are optional too.

**Check the currency that goes with your country.** The command converts the country into a currency using four listed pairs:

| Country | Currency |
|---|---|
| US | USD |
| DE | EUR |
| GB | GBP |
| JP | JPY |

**Expect the macro indicators next.** Once the input is gathered, the command has Claude call the LSEG tool `qa_macroeconomic` for four indicators. GDP growth is pulled as a quarterly series. CPI/inflation and the unemployment rate are both pulled as monthly series. The fourth is the policy rate, or central bank rate. To find out which series are available, Claude is told to search series mnemonics (the identifiers of the data series) with wildcard patterns. For the United States, the command gives `US*GDP*` and `US*CPI*` as examples.